**Operator-only authentication off: a dependency on refreshes**

Operator-only authentication lets a Linked billing operator service account bill linked customers without their OAuth access tokens. Turn it off only once all customers' requests already use their own tokens. From then on, a customer can be billed by their own access token alone, and every customer's requests depend on token refreshes. Whatever stops refreshes, such as switching off **Offline access** or clearing the default workspace, causes all customers' requests to fail as their access tokens expire. Claude Platform OAuth, which includes Linked billing, is a Beta Service.